Riders text a bus-timetable bot that runs on Claude Haiku 4.5 with thinking turned on. It reasons, calls a departures tool, and replies. As soon as a rider writes back "what about the later one?", the request reuses less of the conversation than the developer expected.

This is how prompt caching interacts with thinking on Claude models that do not preserve earlier thinking, a group that includes Claude Haiku 4.5. Adding a user block that is not a tool result, such as plain text after a tool-use exchange, removes all previous thinking blocks from context at that point. The messages that followed those blocks leave the cache too, so it is invalidated. User messages holding only tool results do not trigger this.

Moving the bot to Claude Haiku 5.5 avoids the loss, because that model keeps earlier thinking blocks in the cached prefix by default.